An engineering manager named Priya is deciding whether her team should spend next quarter supporting structured agent instructions in their Model Context Protocol (MCP) client. Her worry is building against a proposal that is still being argued over.

The proposal in question is SEP-2640, the Skills Extension for MCP, and its status is Final. It was merged on September 13, 2026. The extension covers agent skills, which are rich, structured instructions for agent workflows, and carries the identifier `io.modelcontextprotocol/skills`.

Final status does not mean work has stopped. The Skills Over MCP Working Group now concentrates on three things: implementation support, interoperability, and evolution of the published extension. Priya's team would be implementing a published extension whose maintainers are focused on supporting implementations, and she can follow later changes in the modelcontextprotocol/ext-skills repository on GitHub.